**I expected a top-level `/v1/versions` route for Claude skill releases, the way some package registries do it. Where do versions actually live?**

They live under the skill that owns them. In the Claude Platform Skills API, the collection of one skill's versions is `/v1/skills/{id}/versions`, where `{id}` is the skill's ID. That path takes two methods:

```
POST /v1/skills/{id}/versions    Create Version
GET  /v1/skills/{id}/versions    List Versions
```

Send `POST` to add a version to the skill, and send `GET` to list the versions it has. A release tool can therefore build the URL once from the skill ID and use it both to publish and to check the result. A single version sits one segment deeper, at `/v1/skills/{id}/versions/{version}`.